**Q: I'm building my first multi-person video app on Windows with the Zoom Video SDK. Can I point everyone's video at one window and let the SDK arrange it?**

No. The video-sdk/windows skill in the partner-built Zoom plugin (in Anthropic's `anthropics/knowledge-work-plugins` repository) says a multi-participant layout needs one HWND, a Windows window handle, per user. Create a separate window or panel for each participant, including yourself, then subscribe each user's video canvas to that user's own window:

```cpp
// Create separate windows/panels for each user
HWND selfVideoWindow = CreateWindow(...);   // Your video
HWND user1Window = CreateWindow(...);       // User 1's video
HWND user2Window = CreateWindow(...);       // User 2's video

// Subscribe each user to their own window
myself->GetVideoCanvas()->subscribeWithView(selfVideoWindow, ...);
user1->GetVideoCanvas()->subscribeWithView(user1Window, ...);
user2->GetVideoCanvas()->subscribeWithView(user2Window, ...);
```

In this three-person example, the app creates three windows and makes three `subscribeWithView` calls.